**Test plan for a Python function that parses project cost rows**

The function under test handles rows from a Usage and Cost Analytics API cost report grouped by claude.ai project and by the project tag `cost_code` (a label on a project with a value such as `CC-4410`). These reports are in beta and are limited to Claude Enterprise organizations.

```python
from decimal import Decimal

def parse(row):
    tags = row.group.tags or {}
    code = tags.get("claude_project", {}).get("cost_code")
    dollars = Decimal(row.cost.amount) / 100
    return row.group.claude_project_id, code, dollars
```

**Case 1: unit conversion.** Cost figures arrive as decimal strings in cents. An `amount` of `"86400.000000"` must come out as $864.00. The row's `list_amount` uses the same format, so `"96000.000000"` means $960.00.

**Case 2: field locations.** Given a project ID at `group.claude_project_id` and `CC-4410` at `group.tags.claude_project.cost_code`, the function returns both.

**Case 3: a project with no value.** For a row like Office move, which has a project but `null` for `cost_code`, the function returns `None` as the code without raising an error. The `or {}` and the default in `.get("claude_project", {})` provide this.

**Case 4: no project and no value.** A report uses `null` for usage with no project as well, so a row can be `null` in both positions.

**Case 5: aggregation.** Feed in four rows: Market analysis/`CC-4410` at $864, `null`/`null` at $500, Contract review/`CC-4410` at $300 and Office move/`null` at $150. Summing by code must give $1,164 for `CC-4410` and $650 for no value, matching a report grouped only by `cost_code`. A report can also be grouped by project alone.

**Out of scope.** On a seat-based Enterprise plan, seat-covered usage is in neither amount, so no fixture should expect it.